**World Wide Technology as "customer zero" for Claude**

World Wide Technology (WWT) is a large, privately held global technology solutions provider with more than 35 years of experience. Anthropic's customer case study on the company gives its location as North America and its featured product as Claude Code. WWT delivers AI and data, cloud, cybersecurity, networking, data center and automation solutions, and it sells them to enterprises, public sector organizations and service providers. Much of the infrastructure it builds for Fortune 100 companies, hyperscalers and major telecom carriers is configured in WWT's integration centers before it ships.

WWT runs as its own "customer zero" for Claude. The term means that the company proves each use of Claude on its own business first and then brings that experience to the organizations it serves.

Two arguments made up WWT's case for Claude. The first concerned the kind of work Claude could take on: it could act as an agent, carrying a task through many steps. The second concerned reach. Claude Code gave engineers an agent for building software, and Claude gave sellers, sales operations and every other team an agent for their own work. WWT could therefore put one set of tools in front of engineers and business teams alike and govern access to company data in one place.

The uses themselves came from the bottom up. WWT gave its employees Claude and encouraged them to experiment, and they found hundreds of applications, from preparing quotes to researching customers. According to the case study, usage grew from a couple hundred people in the first month to about 9,000 employees a month, more than any other AI tool at WWT.